Less thinking is sometimes available even where zero thinking is not. On a model that always thinks, the approach in the Claude API is to omit `thinking` from the request and choose a lower value for `output_config.effort`. Setting `thinking.type` to `"disabled"` only produces a 400 `invalid_request_error` there. One model in this position is Claude Mythos Preview, where thinking cannot be switched off.